**Worked example: assigning Claude tools across one company**

A retailer has several teams that each want something from Claude. The platform lead matches each request to an Anthropic tool.

The storefront is written in PHP and needs to call the Messages API. The lead picks the PHP client SDK, published on Packagist as `anthropic-ai/sdk` (latest `1.25.0`), which is built around value objects and the builder pattern.

A Ruby support app will stream replies. Its match is the `anthropic` gem on RubyGems (latest `2.25.0`), which brings streaming helpers and Sorbet types.

The inventory service runs on .NET and is written against `IChatClient`. Anthropic's C# SDK integrates with `IChatClient` and supports .NET Standard 2.0+. It installs from NuGet as `Anthropic` (latest `13.25.0`).

Order processing is a Java system with asynchronous flows. The team adds `com.anthropic:anthropic-java` (latest `3.27.0`), where async uses `CompletableFuture` and the interface follows the builder pattern.

In those four cases the developers call the Claude API themselves, sending each request and handling each response.

The remaining requests ask for more than a client, because they need an agent loop, tool execution, and a runtime. Engineers who want to delegate coding tasks to Claude get Claude Code, the agentic coding tool. A team that wants its agent to run in a process it operates builds on the Claude Agent SDK. Another team prefers that its agents run in Anthropic's managed infrastructure, so it chooses Claude Managed Agents.